# Code review: rebuilding `tools` on every Claude API request

**Change under review.** An agent on Claude Opus 5.6, a model with preserved thinking, builds its `tools` array fresh for each request. It empties the array for summary turns, adds entries when an MCP server connects, and drops the file-editing tool in read-only mode.

**Comment 1: freeze the array.** On models with preserved thinking, `tools` comes before all the thinking in the conversation, so it has to be the same on each request. Adding, changing or removing a tool makes the existing thinking invalid, unless the tool is a deferred one. The threshold is low: one reworded sentence in a description triggers it.

**Comment 2: summary turns.** To switch tools off for a single request, keep `tools` untouched and add this field to the JSON request body:

```json
{
  "tool_choice": { "type": "none" }
}
```

**Comment 3: MCP servers and plugins.** A tool that appears mid-conversation is announced by appending a system message (a message with `role: "system"`, on a model that accepts them) that holds a `tool_addition` block. The request also needs the beta header that applies to the case. A newly connected MCP server or plugin is handled the same way.

**Comment 4: removing the edit tool.** The counterpart is a system message holding a `tool_removal` block, again with the applicable beta header. The original `tools` array stays as first sent.

**Comment 5: read-only mode.** A system message saying that edits are forbidden does not guarantee that Claude obeys. Please put the read-only check in the code that runs the tools.

**Verdict.** Changes requested: send a constant `tools` value, use `tool_choice` for tool-free turns, and append addition and removal blocks for later changes.